A release engineer writes a Go job that must register his team's add-on with the company's Anthropic organization the first time it runs, and edit that entry on later runs. His mock server expects PUT for the edit, and the tests fail.

The Anthropic Go SDK uses POST for both operations on an organization's plugins. `client.Organization.Plugins.New` creates a plugin through POST /v1/organizations/plugins. `client.Organization.Plugins.Update` changes an existing plugin through POST /v1/organizations/plugins/{plugin_id}, so it also takes the plugin ID as a string.

```go
// newBody is an anthropic.OrganizationPluginNewParams
created, err := client.Organization.Plugins.New(ctx, newBody)

// updateBody is an anthropic.OrganizationPluginUpdateParams
updated, err := client.Organization.Plugins.Update(ctx, pluginID, updateBody)
```

Each method has its own params type, but both return `*anthropic.Plugin`, so one function in his job can log either result.